The `cold-start-interview` skill, the setup interview of the litigation-legal plugin in Anthropic's anthropics/claude-for-legal repository, structures the practice profile differently for in-house counsel and for firm associates. Its in-house path deals with a portfolio of matters, oversight of outside counsel, reserve methodology and board/audit reporting. Its firm associate path deals with case work instead: matter context, the case theory and pivot fact, a seed brief in house style, and eDiscovery and privilege-log setup.